Dana is about to email her Claude Code usage report to her manager, and she remembers that some of her sessions were on a hobby project with a silly folder name. In a report from the Receipts plugin, project names appear verbatim. For that reason the receipts skill reads the names back to her before she sends the report anywhere, giving her a chance to see what will be on the page. If she wants only the work repository to appear, she can scope the report down with `/receipts for <project>`, for example:

```
/receipts for myrepo
```

The plugin itself publishes nothing; its files land in her home directory.